Stored context is why Miro's Betty Woods says she gets answers she can use immediately, with refinement needed mostly when she is crafting specific messages. She loaded one project with her entire team's strategy, the links between its work and specific OKRs, and how she writes for Slack versus email versus LinkedIn. With that baseline she can dump a problem and her thinking and ask for a recommendation. The project lives in Claude Cowork, and Woods estimated to Anthropic that thought partnership makes up about 80% of her use of it.